**I'm new to managing our Claude API organization, and a colleague needs to join it. Is there an endpoint for adding someone when all I have is their email address?**

There is. The Claude API's beta Organization endpoints include Create Invite, which invites a user to join the organization by email. You call it with a `POST` request to the invites path:

```
POST /v1/organizations/invites
```

The same path answers a `GET` request with the list of the organization's invites, so the HTTP method decides what happens: `POST` on `/v1/organizations/invites` creates an invite, and `GET` on it lists the organization's invites.